Claude Haiku 5.5, with no advisor model, reached 85% on the 198-question GPQA Diamond subset in Anthropic's runs of October 7, 2026. That placed it 6 points under Claude Opus 5.5, which scored 91%. Both models ran at their default effort, two runs each, with server-side fallback off and every refusal marked wrong. The refusal rule matters for Claude Opus 5.5: leaving out the questions that were refused, its score on the ones it answered was 93.5%.